Task 3 of the initiating-coverage skill in Anthropic's financial-services repository lists shortcuts that Claude must not take during valuation. The comparable companies (comps) table has to carry a statistical summary: max, 75th percentile, median, 25th percentile and min. The sensitivity analysis tab has to span multiple scenarios for WACC (weighted average cost of capital) and terminal growth. The price target has to be researched and justified with a specific methodology. Skipping the comps analysis is prohibited, as is building a simplified discounted cash flow (DCF) with no sensitivity.